A dental clinic's reminder service has Claude Haiku 5.5 write one-line appointment texts. The developer wanted a small cap on reasoning, later decided on none, and changed only the mode. The leftover cap now breaks every call.

On the Claude API, the `thinking` object controls whether Claude reasons before it answers. When its `type` is `"disabled"`, or `"between_tools"` (the equivalent that only Claude Sonnet 5.5 accepts), three fields are not allowed beside it: `display`, `budget_tokens` and `block_binding`. Sending any of them produces a 400 `invalid_request_error`:

```text
thinking.{type}.{field}: Extra inputs are not permitted
```

The reminder service should drop `budget_tokens` and send only this:

```json
{"type": "disabled"}
```

Claude Haiku 5.5 accepts `"disabled"` at `high` effort or lower.